**Only the customer's payment setup matters for linked billing, right?**

*Since they're the ones paying, I assumed ours is irrelevant. Anthropic doesn't bill our organization directly.*

Yours matters as well. Linked billing, in beta on the Claude API, requires that your own organization pay Anthropic directly. When Anthropic doesn't bill your organization directly, it can't bill customers on your behalf, and the request is refused with a `403 permission_error` that has no error code. The fix is to bill customers from an organization that does pay Anthropic directly.

Customers face their own version of the rule, reported differently. A customer's organization must also pay Anthropic directly, and billing one that isn't eligible returns 403 `user_profile_not_billable`.